**Getting developer IPs into Claude apps gateway's audit events**

For audit events and per-IP sign-in rate limits to reflect each developer instead of the load balancer, Claude apps gateway has to read `X-Forwarded-For`. It accepts that header only from a TCP peer whose address is in a configured set of front-end ranges, then skips over trusted hops in the chain. On AWS, those ranges are the internal ALB's subnet CIDRs. Untrusted workloads there could spoof client IPs, so don't share those subnets with them, and avoid overlap with your corporate CIDR.

```yaml
listen:
  trusted_proxies: [<your-alb-subnet-cidrs>]
```

That `gateway.yaml` field is `trusted_proxies`, inside `listen`.